A technical writer at a web agency maintains an internal catalog of the add-ons that colleagues use with Claude. For each entry she records exactly which tools it brings, spelled correctly, so that developers recognize the names when they come across them. Today's entry is the add-on for payment work on a client's site that uses GoCardless. The GoCardless plugin in the Claude marketplace, which is for building GoCardless payment API integrations, provides two tools:

```
integrate_with_gocardless
read_gocardless_resource
```

Both names are lowercase with underscores between the words. Her catalog entry therefore gets a tool count of two, with `integrate_with_gocardless` and `read_gocardless_resource` copied as they appear under "Tools" on the plugin's page at claude.com/marketplace/plugins/gocardless.